An infrastructure engineer already has an agent-based code reviewer working with its default settings. He now wants to try the same reviewer on Anthropic's Managed Agents runtime and needs to know what to change.

For the pull request review crew in anthropics/claude-quickstarts, there are two steps. He sets `CREW_RUNTIME=managed`, which runs the same crew with the model loop on Claude Managed Agents, and he installs `ripgrep`, which the search tools in that mode use.

```bash
CREW_RUNTIME=managed python /path/to/pipeline.py --repo . --base origin/main --head HEAD
```

This mode is an adapter. Every tool still runs in his own job, so the default setup is still required: Linux, Python 3.11 or later, git, an Anthropic API key and `bubblewrap`. The `ripgrep` install comes on top of those.